**Q: I quit the Unpaid Intern setup partway through, and one of my tools refuses to link up. I figured /connect is only for adding brand-new tools, so am I stuck?**

No, /connect does more than add new tools. The Unpaid Intern plugin's listing on the Claude marketplace gives the command three jobs: connecting another work tool, picking up where setup left off, and fixing a tool that won't connect. Both of your problems fall under it, since you can use /connect to resume the unfinished setup and to fix the tool that isn't linking. The listing also says the plugin works with as much or as little as your company allows, from fully connected to chat only.